The default allowlist of the Legal Builder Hub plugin, in Anthropic's claude-for-legal GitHub repository, comes pre-configured with three community registries: lpm-skills, Lawvable's awesome-legal-skills, and Lawvable's agent-skills. The repository's maintainers say they have reviewed these registries. An allowlist, in this plugin, declares which registries, publishers, and MCP connectors community skills may use, and a registry is a GitHub location the hub browses for legal skills.